**How to set tool permissions for a Claude Agent SDK agent (TypeScript and Python)**

In the Claude Agent SDK, Claude chooses which tools to call for a task, and your configuration decides whether each call is allowed to execute. These steps configure an agent that explores a codebase and runs its tests.

1. **Auto-approve the tools you trust.** List them in `allowedTools` (TypeScript) or `allowed_tools` (Python). With `["Read", "Glob", "Grep"]` listed, those three run without a prompt, apart from exceptions such as reads from network paths.
2. **Block what must never run.** Put those tools in `disallowedTools` or `disallowed_tools`. A tool in this list is blocked regardless of any other setting.
3. **Scope broad tools.** A rule such as `"Bash(npm test)"` auto-approves one specific command instead of every shell command.
4. **Choose the level of oversight.** `permissionMode` or `permission_mode` sets how much human oversight applies. The SDK evaluates the active mode together with your allow and deny rules in a fixed order.

In TypeScript, steps 1, 2 and 4 look like this:

```typescript
const options = {
  allowedTools: ["Read", "Glob", "Grep"],
  disallowedTools: ["Write"],
  permissionMode: "default",
};
```

Leaving a tool out of the allowed list does not remove it. `Edit` appears in neither list above, so it remains available to Claude. A call to an unlisted tool that needs approval falls through to the permission mode and to `canUseTool`, your approval callback. Under `"default"` mode, such a call triggers the callback, and having no callback means that the call is denied.